**Someone told me Rhizome AI's Enterprise tier reaches India and some Middle Eastern regulators too. True?**

That's correct. In the Claude Marketplace listing for Rhizome AI, the additional databases for Enterprise accounts include a line headed "More" with seven authorities: Argentina ANMAT, India CDSCO, South Africa SAHPRA, Saudi SFDA, Türkiye TİTCK, Israel MoH and UAE EDE. They are part of the 50+ extra databases that Rhizome says Enterprise accounts can search, all translated to English. The same Enterprise group also holds Japan's PMDA, China's NMPA/CDE, South Korea's MFDS, Brazil's ANVISA and Taiwan's TFDA/CDE.